# Incident review: a refactor breaks a Managed Agents webhook receiver

This illustrative review follows a Python and Flask service that receives Claude Managed Agents webhooks, the HMAC-signed POSTs that Anthropic sends when session or vault state changes. A refactor caused three problems.

**Every delivery was rejected.** An engineer had started reading the body with Flask's `.get_json()` and passing re-serialized JSON to `client.beta.webhooks.unwrap()`. That altered the bytes and broke the MAC, so verification raised each time. Express's `.json()` creates the same trap. The fix restored the raw body:

```python
event = client.beta.webhooks.unwrap(
    request.get_data(as_text=True),
    headers=dict(request.headers),
)
```

**The new host had no signing secret.** While investigating, the team moved the service to another machine and found that nobody had kept a copy of the secret. They expected to read it again in the Console. The 32-byte, `whsec_`-prefixed value is shown once, at creation, and has to be stored at that moment. The team turned to secret rotation, which the Console supports under Manage -> Webhooks.

**Some users were notified twice.** The refactor had also dropped the duplicate check. Deliveries can be retried, and each retry was being processed as new. The check came back keyed on `event.id`, which stays with the event across delivery attempts:

```python
if event.id in seen_event_ids:
    return "", 204
seen_event_ids.add(event.id)
```

`seen_event_ids` is the service's record of handled events. An ID found there is acknowledged with 204 and not processed again.

**Follow-up actions.** The team added a test that sends one event ID twice, a review rule against parsing the body before `unwrap()`, and a step in the setup procedure for saving the secret at creation.